**Storage and webhook checks for Zoom Scribe**

The storage and webhook step of the Scribe 5-Minute Preflight Runbook, in the partner-built Zoom plugin for Claude, lists four things to confirm. The fast mode file URL or upload path must resolve. Batch input and output URIs must be valid. For S3 mode, AWS or pre-signed access must be set correctly. If notifications are expected, the webhook URL must be public HTTPS. The runbook's decision tree sends batch jobs that queue but never complete back to these same areas: storage auth, URIs or webhooks.